Priya maintains a payments backend and has set up a helper in Claude Code to check her code for vulnerabilities. It rarely gets called when she wants it, and she suspects the two-word label she gave it.

The helper is a custom subagent, a reusable specialist with its own context window that Claude Code can delegate to automatically. Claude uses the subagent's description field to decide when to delegate. Anthropic's subagents guide of April 7, 2026 therefore advises being specific about the trigger conditions, and not just the capability. Its comparison fits Priya's case: "Reviews code for security issues before commits" routes better than "security expert." The first wording states both the job and the moment it applies, so Priya rewrites her description to say when the reviewer should run.